**First time calling Claude from code. For a support ticket routing project, what has to be set up on the Anthropic side?**

Two things. Install the Anthropic SDK, and obtain a credential for the Claude API.

The kind of credential can depend on where the code runs. For a service, such as a deployed router that classifies incoming tickets, Workload Identity Federation is one option. For work on your own machine, CLI sign-in is an option. These two are examples of suitable credentials.

The SDK and credential cover only the Claude side of the project. You also need access to, and familiarity with, your existing support ticketing system, plus a sample set of historical support tickets for testing.